**How do I tell Claude which of my functions it's allowed to call?**

*I have a Python function that returns the current time. How does Claude find out it exists?*

You describe the function in a JSON schema and pass that schema in the `tools` parameter of `client.messages.create()` in the Claude Messages API. The parameter takes a list, and each JSON schema in the list describes a function that Claude can call. Including `tools` in the request is what enables tool use.

```python
response = client.messages.create(
    model=model,
    max_tokens=1000,
    messages=messages,
    tools=[get_current_datetime_schema],
)
```

Here `get_current_datetime_schema` is the JSON schema describing a function named `get_current_datetime`. Note that the list holds the schema that describes the function, not the Python function itself.